After months of adding project instructions, extensions and automation scripts to Claude Code, a backend developer finds it behaving oddly. She can't tell whether one of her own additions is responsible, and she would rather not remove them one by one to find out.

Claude Code 2.1.169 added the `--safe-mode` flag for troubleshooting of this kind. It starts Claude Code with all customizations disabled: CLAUDE.md, plugins, skills, hooks and MCP servers. She launches it this way:

```bash
claude --safe-mode
```

The release also added `CLAUDE_CODE_SAFE_MODE` alongside the flag for the same purpose. With every customization off, she can repeat the task that misbehaved and compare the result with a normal start, which helps show whether her additions are involved.